**Can the Threads Insights plugin for Claude tell me which specific followers live where?**

No, its audience skill works at the aggregate level. In the Threads Insights - Automations.app plugin, `threads-audience-demographics` interprets aggregate Threads audience locations or demographic breakdowns, and it does so without exposing individual data. Aggregate here means figures about the audience as a group, as opposed to details about a particular person. The skill also depends on what is available: it interprets the location or demographic breakdowns that exist for the audience. You could ask it to explain an available location breakdown for your audience as a whole, but identifying single followers falls outside what it is described as doing.